A computational biologist spends an hour each Monday walking Claude through the same chore, one message at a time. It is quicker than doing the job by hand, yet nothing moves once he leaves for a meeting.

AI Fluency for Scientists (beta), a Claude Academy course, names this limit: in a chat you direct every step, so the AI saves you time only while you are present. The alternative is working agentically, which means handing over a whole workflow and knowing whether you can trust what comes back. The part of the course called "Learn to work agentically" teaches both halves. By its end he would have a tested skill that does part of his work the way he would do it, plus an agent that reports on his field every week.